Testing a home-brewing companion, a QA engineer files a bug: one question about fermentation was declined and answered by a backup model, and the harmless questions after it came from the backup too.

This is expected behavior of server-side fallback, the Claude Messages API beta (`server-side-fallback-2026-07-01`) that reruns a refused request on another model. It is called sticky routing. Once a fallback has run in a conversation, later requests in that conversation can skip the requested model and go straight to the fallback model for about 1 hour. The API saves an attempt that is likely to be declined.

The app continues the conversation by sending the assistant turn back with its `fallback` block in place, and by keeping the beta and the `fallbacks` field on later requests. Tests should read the response's `model` field instead of assuming that the requested model replied.